The water utility where Andre Castellanos is an organization owner uses a connector that its tenant set up in Claude for Government. His engineers need a version configured differently. Andre's first idea was to add a second connector under a new name and tell everyone to remember which one to pick.

Reusing the name is the mechanism that fits. When an organization owner adds a connector or plugin with the same name as one inherited from the tenant, the organization's version takes priority over the inherited one for that organization's members.

Andre opens the organization view of the admin portal and goes to **Settings > Config**, where the tenant's connector is labeled **Inherited from your tenant** and cannot be changed. He notes its name and adds his own connector with that same name, so his engineers get his version.